An older copy of a widget in a Claude conversation can still send messages and still hand data to Claude after a newer copy has appeared, because every live MCP App instance acts independently. The data that a widget exposes this way is read by Claude through a tool call instead of being delivered with what the user types. The MCP Apps term for it is a model-context update.